**Arguments of `client.Messages.New` in Go**

`client.Messages.New` in the Anthropic SDK for Go takes two arguments in a fixed order. First comes a context, from Go's `context` package. Second comes an `anthropic.MessageNewParams` struct describing the Claude API request. The SDK's getting-started example passes `context.TODO()` and fills in three fields of the struct: `MaxTokens`, `Messages` and `Model`.

```go
message, err := client.Messages.New(
	context.TODO(), // first: context
	anthropic.MessageNewParams{ // second: request parameters
		MaxTokens: 1024,
		Messages: []anthropic.MessageParam{
			anthropic.NewUserMessage(anthropic.NewTextBlock("What is a quaternion?")),
		},
		Model: anthropic.ModelClaudeOpus5_6,
	},
)
```